**Why is `nbf` earlier than `iat` in agent tokens since we upgraded self-hosted Claude Managed Agents? Clock bug?**

Your clocks are fine. When you upgrade from 0.17.0 or earlier, the new release adds an `nbf` claim to agent tokens and sets it 15 seconds before `iat`.

That has two consequences for a service that verifies these tokens. If it limits how long a token may live, it should count from `iat` and not from `nbf`. It also shouldn't insist that `nbf` be present while a rollback remains possible: the old release doesn't send the claim, so its tokens won't have it.